**AWS variables are set, yet requests don't reach Bedrock**

On a shared build server, Tomás finds `AWS_REGION`, `AWS_PROFILE` and `AWS_BEARER_TOKEN_BEDROCK` already exported. He assumes the `ant` CLI, the official Claude Platform command-line tool, will notice them and talk to Amazon Bedrock. It doesn't.

This is intended. AWS machines set those three variables for other tools, so `ant` does not read any of them, on their own, as a request to use Bedrock. Exactly two settings select Bedrock: the `ANTHROPIC_BEDROCK_REGION` environment variable and the `--bedrock-region` flag. Tomás adds the variable to his job:

```sh
export ANTHROPIC_BEDROCK_REGION=us-east-1
ant beta:bedrock:agents list
```

Once Bedrock is selected, the AWS settings matter again. `AWS_PROFILE` can supply the credentials that sign requests, and a set `AWS_BEARER_TOKEN_BEDROCK` is sent as a bearer token in place of signing.